**Q: I'm new to peer analysis. How does Anthropic's comps skill for financial services calculate the different profit margins?**

The comps-analysis skill, part of the market-researcher plugin in Anthropic's financial-services GitHub repository, defines three margin ratios. All three use revenue as the denominator:

```excel
Gross Margin = Gross Profit / Revenue
EBITDA Margin = EBITDA / Revenue
FCF Margin = Free Cash Flow / Revenue
```

Only the numerator changes. Gross margin uses gross profit, EBITDA margin uses EBITDA (earnings before interest, taxes, depreciation and amortization), and FCF margin uses free cash flow. "Comps" is short for comparable company analysis, the spreadsheet the skill teaches Claude to build, in which a company's operating metrics and valuation multiples are set beside those of its peers.